The proxy (`mcp-proxy`) of a Claude Enterprise MCP tunnel records how it routed a request to your MCP server in one of two ways. It logs either `request completed` with your server's status, or a proxy error. The proxy error cases cover `421` and redirects. A `404` can mean that the path in the connector URL is wrong.